**Q: I changed `workspace_id` with `ant profile set`, but I'm still seeing the old workspace's files. Did the edit fail?**

You may be missing a second step. `ant profile set`, in Anthropic's `ant` CLI for the Claude API, changes a profile's config but does not rebind credentials that were already issued. Your existing token remains tied to the workspace it was minted for, and the API shows only that workspace's resources.

After changing a profile's target, log in again under the same profile to mint a token for the new one:

```sh
ant profile set workspace_id wrkspc_01... --profile <name>
ant auth login --profile <name>
```

`ant auth status` then shows the active workspace.